`cost_type` and `token_type` are exempt from the "another dimension" rule that governs project grouping in the Usage and Cost Analytics API, and so are `claude_project_id` and project tags. Everything else, `model` for example, counts as another dimension. When a request that groups by project or project tag includes one, its longest range is 3 days with `time_bucket_width` at `1d` or unset, it can still group by up to 5 project tags, and the `1h` and `1m` widths aren't supported. Project and tag reporting is in beta, with the header `analytics-usage-cost-2026-08-24`.